**CLI or SDK for setting up agents and environments in Claude Managed Agents: which one is the default choice?**

The CLI. The recommended route is to define agents and environments as files kept in version control and to sync them with `ant apply`.

The second route is creating them in code, which in TypeScript means `client.beta.agents.create` and `client.beta.environments.create`. It exists for cases where you must provision programmatically. If you go that way in production, put the create calls in a setup step and keep them out of the request path.

Whichever route you take, the agent is persistent, so your application stores its ID and hands it to each `client.beta.sessions.create` call instead of building a new agent.